Cards that display timeframe and relative cost, a filter for categories, a Browse/My List switch and a saved count that updates on its own all came from one written description of a bucket list app. These features appear in a Claude Academy example of what Claude creates when given a concept and a design standard: a fully interactive application that the person can click through and browse, styled the way they specified.